**Q: Managed Agents session went idle. How do I find out why?**

Read the `stop_reason` object on the `session.status_idle` event. In the Claude API's Managed Agents beta, that event means the agent has paused and is waiting for user input, and `stop_reason.type` gives one of five reasons:

- `end_turn`: the turn finished naturally.
- `requires_action`: the agent is blocked on input from your client.
- `retries_exhausted`: errors used up the retry budget, or an error escalated to exhausted status.
- `budget_reached`: the session's budget stopped the agent.
- `refusal`: the model's response was refused.

`stop_reason` is an object rather than a bare string, so branch on its `type` field. This excerpt shows the relevant part of an event returned by `GET /v1/sessions/{session_id}/events`:

```json
{
  "type": "session.status_idle",
  "stop_reason": { "type": "end_turn" }
}
```